Every morning Farid pastes the same paragraph about his web shop's repository into Claude Code: how it is laid out and how he likes things done. He would prefer the project to carry its own guide.

Running `/init` in Claude Code initializes the project with a `CLAUDE.md` guide:

```
/init
```

For a fuller setup, Farid can set `CLAUDE_CODE_NEW_INIT=1`. With that setting, `/init` becomes an interactive flow that also walks through skills, hooks and personal memory files.

Farid tried Google Gemini CLI last year, and its configuration may still be around. If `/init` finds OpenAI Codex or Google Gemini CLI configuration, it offers to carry it over with `/import`, the command that brings another tool's configuration into Claude Code. Once the starter file exists, `/memory` lets him refine it.